Most messages to a car-repair assistant are quick ("what oil grade?"), but some ask for a full diagnosis of an intermittent electrical fault. The developer's workaround is one high effort level for the entire conversation.

Per-message `effort` fits better: a system message carries an `output_config` that sets the effort at that point in the conversation. On Claude Models on Google Cloud (Anthropic managed) the feature is in beta; its beta name is `mid-conversation-output-config-2026-07-01`.

The models covered on this platform are:

- Claude Opus 5, Claude Opus 5.5 and Claude Opus 5.6
- Claude Sonnet 5.5 and Claude Sonnet 5.6
- Claude Haiku 5.5
- Claude Fable 5.1 and Claude Fable 5.2
- Claude Mythos 5.1 and Claude Mythos 5.2

Claude Sonnet 5.5 and Claude Haiku 5.5 need thinking on, or the request returns a 400.